Ines pays for a Max subscription and builds mobile games on her own. A friend described handing Claude ten tasks in one conversation and watching them run in parallel. Ines has checked the sidebar at claude.ai/code, the desktop app's Code tab, the **More** menu, and the tabs in **Your library**, and found nothing like it.

Her friend was using Claude Code Projects, which is in public beta on Pro, Max, Ultra, Team, and Enterprise plans. A project is an ongoing conversation in which Claude starts a thread for each task. Being on a listed plan doesn't guarantee that the item shows up: on Pro, Max, and Ultra, a missing **Projects** item can mean that Anthropic has not turned Projects on for the account. Team and Enterprise plans differ, because there the step is to ask an Owner to turn Projects on.